**Q: `content[0].text` worked on Claude Opus 4.8. Why is it unreliable on Claude Fable 5.2?**

The first block of a Messages API response from Claude Fable 5.2 isn't necessarily text. Adaptive thinking is always on for this model, and responses can place `thinking` blocks ahead of the `text` blocks. Check each content block's `type` and pick out the ones you need instead of relying on position.

Don't discard the `thinking` blocks just because you skip them when reading the answer. In a tool-use loop, where your code runs a tool and returns its output to the model, send the `thinking` blocks back unchanged along with the tool results. This applies to empty `thinking` blocks as well.